Anneliese, a research software engineer, types a timing rule containing `SUN` into Claude Code Desktop, and the form won't take it. She is using the **Custom** schedule option of a local scheduled task, found in the task's **Edit** form and in the full-page form (Claude Desktop 1.1.5368 or later).

Custom runs the task on a cron expression that is evaluated in her local time. This one means 9:00 AM each day:

```
0 9 * * *
```

Three rules explain most rejections. Days of the week and months must be written as numbers, because their names aren't accepted. Sunday is `0`, not `7`. The form also rejects any expression that runs more often than once per hour.

For 9:00 AM on Sundays, Anneliese enters:

```
0 9 * * 0
```

She doesn't convert the hour to another time zone, since the expression follows local time.